**Where to keep a long-lived key**

Kwame, a research software engineer, pasted the secret for his lab's AWS-billed Claude workspace into his shell startup file so that Claude Code would always find it. The value is now exported globally, and he'd like a narrower home for it.

The secret is a workspace API key for Claude Platform on AWS, the Anthropic-operated Claude API with AWS authentication and billing. Claude Code reads it as `ANTHROPIC_AWS_API_KEY`. The key is long-lived and should be treated like any other production credential.

Claude Code's user settings file has an `env` block, which is a convenient way to scope the key to one machine without exporting it globally. Kwame removes the export line from his shell startup file and sets `ANTHROPIC_AWS_API_KEY` in that `env` block. Claude Code sends the key as `x-api-key`, and the key takes precedence over any AWS credentials in his environment.